For weeks, the test suite of a crossword-clue generator presented one saved identity token several times per run to log in to the Claude API. After an identity provider upgrade, only the first attempt succeeds. The newer tokens contain one extra claim, `jti`.

That claim activates the single-use check in Workload Identity Federation, the feature that exchanges an identity provider's JWT for a short-lived Anthropic access token. JWTs without `jti` fall outside the check, which explains the earlier behavior. A JWT that carries `jti` can be exchanged once for each issuer, and Anthropic rejects a repeat exchange of that same `jti` as a replay.

The issuer's `check_jti` field controls the check and is enabled by default. With it left on, the tests need a newly issued JWT, with a new `jti`, for every call to `POST /v1/oauth/token`.